A solicitor advises three clients who handle other people's AI software in Europe. None of them built it, and he needs to tell their positions apart.

The cold-start-interview skill in the ai-governance-legal plugin, part of Anthropic's claude-for-legal repository, describes three EU AI Act roles that fit such intermediaries:

- An **importer** brings an AI system into the EU from a provider established outside the EU.
- A **distributor** makes an AI system available on the EU market without being its provider or importer.
- An **authorized representative** is established in the EU and acts on behalf of a non-EU provider.

The skill offers these descriptions when the user isn't sure which role applies. It assesses roles system by system, so one client could hold different roles for different software.